# Claude Design on an Individual Plan: Questions and Answers

**Do I need a business plan to use Claude Design?**
No. Claude Design is available on Free, Pro, Max, and Ultra, as well as on Team and Enterprise.

**How long can I use claude.ai/design?**
Until December 14, 2026, when the standalone Claude Design site closes. Claude Design now lives in Claude, so move your projects there or download them ahead of that date.

**Will my projects stop working if I wait a few weeks?**
They keep working in the standalone version up to the closing date. In the meantime, the Artifacts page in Claude lists as many as 300 of your most recent standalone projects. Those entries open in the standalone version until you move them.

**I customized one of the built-in starter themes. Will that design system come along?**
It won't. A design system made from a built-in starter theme is left out of the move, and editing it doesn't change that. Empty design systems are left out as well.

**My design system is published. Will other people get it when it moves?**
Not on an individual plan, where nothing is shared. The behavior you may have heard about applies to organizations that have the Organization-wide sharing setting on. In that case most published, non-private design systems are shared with everyone in the organization when they move, and each member sees them in the design system menu.